`permissions.blockWritesOutsideWorkingDirectories` arrived in Claude Code as the write-side counterpart of an existing setting. When Anthropic announced it, the changelog noted, "Reads already have a matching setting." The new setting concerns three tools, Write, Edit, and NotebookEdit, and makes them refuse paths outside the working directories in every permission mode.

```
permissions.blockWritesOutsideWorkingDirectories
```